**Shared fields of four browser tool use blocks in the Claude Messages API**

`BrowserFileUploadToolUseBlock`, `BrowserFindToolUseBlock`, `BrowserFormInputToolUseBlock` and `BrowserGetPageTextToolUseBlock` are objects in the Claude Messages API that represent calls to the browser actions `file_upload`, `find`, `form_input` and `get_page_text`. All four carry the same six fields: `type`, which is `"tool_use"` and defaults to that value, `id`, `caller`, `input`, `name` and `toolset_name`. The `name` field holds the action's own name, while `toolset_name` is `"browser"` in every one of them. The `find` block shows the layout:

```
BrowserFindToolUseBlock object
  type: "tool_use"
  id: string
  caller: ToolUseCaller
  input: BrowserFindInput
  name: "find"
  toolset_name: "browser"
```